Two shortcuts look ready to ship for a weather-briefing service for sailors on the Claude API. One was timed on a single request, and the other's saving was worked out from logs. Neither touched the test set.

Both routes are legitimate in a measured latency search, which measures each change by the cheapest route that can see it. They show seconds only, however, and say nothing about answer quality. Each such change still has to meet the eval once. That happens either inside a combination (a set of changes switched on together) or in the later check that removes each kept change once from the chosen results.

The log-sized change has a narrower path, because changes sized from logs aren't crossed into the combinations. It meets the eval in that later check, whose passes also add once each change left out.